**Feature spec: a "Disconnect Claude billing" button**

*Goal.* Customers of our app can end Linked billing (Claude Platform OAuth, beta) from our settings page. The button calls a Python handler.

*Handler.* It posts to `auth.claude.com` with our app's client authentication. The client assertion, a JWT, is read from the file named by `CLIENT_ASSERTION_FILE`. `httpx2` ships with the Anthropic SDK.

```python
import os
from pathlib import Path

import httpx2

def disconnect(connection_id):
    assertion = Path(os.environ["CLIENT_ASSERTION_FILE"]).read_text().strip()
    response = httpx2.post(
        "https://auth.claude.com/v1/oauth/revoke",
        json={
            "connection_id": connection_id,
            "client_id": "clid_01ABcDeFgHiJkLmNoPqRsTuV",
            "client_assertion_type": "urn:ietf:params:oauth:client-assertion-type:jwt-bearer",
            "client_assertion": assertion,
        },
        timeout=10,
    )
    if not response.is_success:
        raise RuntimeError(f"Revoke failed: {response.status_code} {response.text}")
    return response.json()["revoked_connection_ids"]
```

*Double clicks.* A second call with the same `connection_id` does no harm. It finds nothing to end and returns an empty `revoked_connection_ids`. An unknown ID can produce the same empty list, so the page shows "Disconnected" only after we check whether the customer is linked.

*Confirmation text.* It must not promise an immediate stop. New requests that bill the customer typically cease within about 10 seconds, whoever did the unlinking. Requests already running finish, and the customer is billed for them.

*Notification.* Anthropic emails the customer's Admin and Billing members after a back-end unlink, whether it goes through `auth.claude.com` or the Claude API. It sends no such email for a Console unlink. Since Anthropic doesn't guarantee that an email is sent or delivered, our handler also sends our own message every time.